**What does `Anthropic::VertexClient` depend on?**

*I ran `bundle add anthropic` and plan to use `Anthropic::VertexClient`. I figured that one gem is everything. Am I missing a dependency, and which Google offering does this class talk to?*

You need one more gem. `Anthropic::VertexClient` requires `googleauth`, so add that to your application as well. This class is how the Anthropic Ruby SDK supports Claude Models on Google Cloud (Google managed).

Check the words in parentheses against what your organization uses, because there is a similarly named offering. Claude Models on Google Cloud (Anthropic managed) is reached through a different class, `Anthropic::GoogleCloudClient`, which is in beta and also needs `googleauth`. If yours is the Google managed one, `Anthropic::VertexClient` plus `googleauth` is the right pairing.